Some Claude API features are unsupported once a request uses the `thread` field, which makes compatibility an early question for any integration considering it. On the caching side, `cache_control` is something a thread can use. The field also follows its own rules. All of this belongs to the feature called Message Threads.